**Connecting through a jump host in Claude Desktop SSH sessions**

An SSH session that goes through a jump host, whether by `ProxyJump` or by a `ProxyCommand` written `ssh -W %h:%p host`, faced an added requirement in Claude Desktop v3.1623.0, released on 2026-10-20. Each jump host needed its own place on the list of allowed hosts, entered by its `HostName`. That list is the managed configuration key `sshHostAllowlist`, which is in beta.